**Two RBAC Groups can share a name**

A Claude Enterprise tenant can hold more than one RBAC Group with the same label, because the Claude API does not refuse a new group for reusing a label. The field involved is `name`, which appears both in the body of Create RBAC Group (`POST /v1/organizations/rbac_groups`) and in the returned `RBACGroup` object, and its uniqueness is not enforced. The RBAC Groups API is restricted to Claude Enterprise organizations.